# How Claude Tag works in Slack

Claude Tag brings Claude into an organization's Slack channels, with access that administrators govern. It is offered on Team and Enterprise plans on Anthropic's first-party service. A person in a channel tags `@Claude` into a problem and hands over the work, and the results come back in the same thread.

## Where the conversation happens

Slack is the interface. People write to Claude Tag in a channel, in a thread or in a direct message, and the reply appears in that same place. In a channel, including the `@Claude` mention guarantees that Claude picks the message up, so a request that must be handled should contain the mention.

## What the channel sees

As Claude works through a task, it posts a checklist in the thread. A teammate who opens the thread can read which steps are done and which is in progress. The whole exchange remains visible to the channel.

## Where the work executes

The conversation lives in Slack, but the task itself runs in an ephemeral sandbox, a temporary working environment, and not on the requester's computer. The sandbox has three stages:

1. It is created when a conversation starts.
2. It holds any code or files that Claude is working with.
3. It is discarded once the conversation goes idle.

A request therefore touches two separate places. The Slack thread carries the request, the checklist and the results, while the sandbox temporarily holds the code and files behind them.